**Decision guide: where does a file belong in an Agent Skill?**

The only file that an Agent Skill must have is `SKILL.md`, which carries the skill's metadata and instructions. Beyond it, the skill directory may contain any files and directories. Three optional directories, `scripts/`, `references/` and `assets/`, are recommended conventions for organizing common types of content. To choose among them, ask what the agent will do with the file.

*Will the agent run it?* Put it in `scripts/`, the directory for executable code. The agent implementation determines which languages are supported, so consider the agent that will use the skill. Python, Bash and JavaScript are common options.

*Will the agent read it for extra knowledge when a task needs it?* Put it in `references/`, the directory for additional documentation. Typical files are:

- `REFERENCE.md`, a detailed technical reference
- `FORMS.md`, form templates or structured data formats
- domain-specific files such as `finance.md` or `legal.md`

*Is it a static resource?* Put it in `assets/`. This directory suits three kinds of content:

- templates, whether document templates or configuration templates
- images, such as diagrams and examples
- data files, such as lookup tables and schemas

*Does it fit none of these?* Add the file, or a directory of your own, to the skill anyway. The three names are recommendations, not requirements, and the Agent Skills format allows additional files and directories. For the same reason, a skill with no code needs no `scripts/` directory, and a skill made of `SKILL.md` alone meets the minimum structure.